Marisol plans delivery schedules for a regional bakery and has built a small planning tool on Claude through Amazon Bedrock. When a schedule comes out wrong, she sees only the finished answer and cannot tell which constraint was misread.

Extended thinking fits her problem. This Claude feature gives the model time to reason through a complex problem before it generates its final response. The reasoning shows how Claude breaks the problem down, what it considers and how it reaches its answer, which is what she needs for debugging.

On Claude Opus 5 and Claude Sonnet 5, thinking is on by default, but the reasoning text is omitted unless requested. In Python she asks for it like this:

```python
additional_model_fields["thinking"] = {
    "type": "adaptive",
    "display": "summarized"
}
```

She pays for all thinking tokens, and thinking adds latency.